**My config worked before, but now self-hosted Claude Managed Agents logs `has invalid keys`. What do I change?**

Remove the setting that the message names, then run the same command again. A line like `'server' has invalid keys: {setting}` tells you that the release you're starting has no setting by that name, so changing its value isn't the fix. The entry has to be deleted.

If you deploy on Kubernetes, look in the server values file, where settings sit under `server.config`. Find the key shown in place of `{setting}` there and take it out before you rerun.